**Can I use an allowlist and a blocklist together on web fetch?**

*My plan for Claude's web fetch tool is to list permitted sites and also list a few forbidden ones in the same tool definition. That should be fine, shouldn't it?*

It isn't: `allowed_domains` and `blocked_domains` cannot be combined, so pick one. With `allowed_domains`, Claude may fetch only from the domains you list:

```json
{
  "type": "web_fetch_20250910",
  "name": "web_fetch",
  "allowed_domains": ["example.com", "docs.example.com"]
}
```

With `blocked_domains`, you name the domains Claude must never fetch from:

```json
{
  "type": "web_fetch_20250910",
  "name": "web_fetch",
  "blocked_domains": ["private.example.com"]
}
```

Both parameters are optional. Choose the first when you know the full set of sites you want, and the second when you only need to exclude specific ones.